Friday afternoon, a developer at a tutoring marketplace is about to point its Claude login at the authorization server behind its connector. Students use that login daily, so she pauses to check the consequences.

The task belongs to sign-up from a connector, in the signing in with Claude beta. The OAuth app in the Claude Console needs a redirect URI that points to the authorization server. If a registered URI already does, nothing has to be added. Otherwise, she adds one on the app's **Settings** tab and clicks **Save changes**.

The pause is justified: on a live app, a new redirect URI can start a review, and a review can limit sign-in to test users. She first reads the list of registered URIs, finds none that fits, and schedules the change for a quiet week.